More than 4,200 public metabolomics studies ("4,200+"), RefMet nomenclature, and m/z lookups are reachable in Claude Science through Metabolomics Workbench, using the skill `metabolomics-workbench-database`. For details on an individual compound among 220K+ human metabolites, such as its pathway membership, NMR/MS spectra, biomarker associations, or properties, Anthropic's research app turns to the Human Metabolome Database through `hmdb-database`. These two optional Python skills are the ones Claude Science lists for metabolomics.